Costs for a wedding-venue research agent rose by a tenth, yet nobody changed its prompts or model. The only recent edit was to the agent's configuration, where a teammate fixed its location to the United States.

That edit explains the bill. In Claude Managed Agents, `inference_geo` in an agent's model configuration pins the geography that serves model requests for sessions running that agent. When the pin is `"us"`, those model requests are priced at 1.1x the standard rate, the same multiplier that US-only inference carries in the Messages API on Claude 4.6 and later models.

If the US pin isn't wanted, `"global"` has standard pricing. The pin can also be overridden for a single session at session creation. Removing it makes the agent follow the workspace's default inference geo on each request, so that default is worth checking first.